Before releasing a music-lessons app with Zoom calls on both iPhone and Android, a solo developer named Hana wants a checklist of what each phone platform needs. Her students often leave the app to open sheet music, so audio has to keep playing in the background.

The Zoom plugin, a partner-built plugin in Anthropic's knowledge-work-plugins repository, lists the platform requirements in its known-limitations reference. On iOS, a Zoom integration requires camera and microphone entitlements, and background audio requires special configuration, which matters directly for Hana's students. On Android, the app requires runtime permissions for the camera and microphone, and ProGuard rules may be needed.

Hana's checklist therefore has two iOS items, the entitlements and the background audio configuration, and two Android items: requesting camera and mic permissions at runtime, and finding out whether her build needs ProGuard rules.